**Q: Columns on the candidate list in Claude for Manufacturing's supplier quote skill?**

Five: Supplier, ID, Approval status, Basis and Requalification. The list is produced in step 8 of the `supplier-quote-request` skill. One of the skill's example rows reads:

| Supplier | ID | Approval status | Basis | Requalification |
|---|---|---|---|---|
| Example Plating | VEND-5133 | **not confirmed approved** | NetSuite vendor, category finishing; not on the approved table | first article and a process audit before production |

Counts taken from the list have to be traceable. Every count, whether of approved suppliers, not confirmed approved suppliers or single-source commodities, goes in the figures block along with the table and filter it came from.